**Tenant usage keys** is an Admin Console setting in Claude for Government that lets tenant administrators create keys that read usage and estimated cost across organizations. It is off by default. Saving it as off for an organization excludes that organization from what the keys read, unless the tenant has locked the setting on. Turning it off does not hide the organization's usage from tenant administrators.